**Q: If I send a dozen images to the Claude Messages API and get `image_dimensions_too_large`, I assume the error points only at the first oversized one and ignores any inside tool results. True?**

No on both counts. The error details, an `ImageDimensionsTooLargeErrorDetails` object, include `paths`, an array of strings that gives the position of every image over the limit. The positions are listed in the order you sent the images, and nested blocks are included. The entries take forms such as these:

```
messages.0.content.1
messages.0.content.1.content.0
```

The second, longer form is the position of an image inside a `tool_result` block. The limit itself is in the same object's `max_side_length_pixels` field.